**Customer topped up, but requests are still refused**

*Our linked customer's calls started failing because their account had nothing left to pay with. They added funds a minute ago and it's still failing. What now?*

Give it a little time. In Anthropic's linked billing (beta), where a customer's own Claude Console organization pays for the requests your platform marks as customer-paid, those requests may be refused if nothing on the customer's account can pay. After the customer adds funds, the purchase can take some time to apply. While you wait, you can pause the feature or resend the request as platform-paid by leaving out `billing_policy`. If you cover the usage, tell the customer for how long.